A developer building a homework-help chat app wants to answer students and also catch inappropriate messages. Separately, she needs an automated way to grade how well her model performs. Both jobs match examples in Anthropic's "Building Effective AI Agents" guide under sectioning, an approach to parallelization in which different parts of a task go to separate calls that run at the same time. The guide's first example is guardrails: one model processes user queries while another screens for inappropriate content. Its second example is automated evaluations, where each call evaluates a different aspect of model performance. So her app can run an answering model alongside a screening model, and her test harness can give each quality she cares about its own evaluation call.